**Q: Wouldn't it be simpler for my MCP client to run the third-party OAuth flow itself and hand the token to the server?**

MCP proposal SEP-1036 (created 2025-07-22) calls that idea tempting and rejects it. If the MCP client obtains user tokens from a third-party authorization server, the MCP server becomes a token passthrough server, which MCP's Security Best Practices explicitly forbid. Payment flows raise a similar problem: the client would need to perform PCI-compliant payment processing, which is not a desired requirement for MCP clients.

URL mode elicitation is the proposal's alternative. The server directs the user to an external URL, and the sensitive interaction bypasses the client. SEP-1036 is a Final proposal kept as a historical record, with authoritative requirements in the current MCP specification.